Every run of Diego's agent fills the sandbox's violation report with lines about `/etc/hosts`, burying the entries he wants to read. The Python Agent SDK lets him leave them out with the `ignoreViolations` sandbox setting, whose type is `SandboxIgnoreViolations`, an alias for `dict[str, list[str]]`.

Each key matches part of a command, or is `*` for every command. Each value lists text to match in a violation line:

```python
sandbox_settings = {
    "enabled": True,
    "ignoreViolations": {"*": ["/etc/hosts"]},
}
```

With this entry, violations that mention `/etc/hosts` are hidden whichever command caused them. Diego could replace `*` with part of one noisy command to narrow the match.

The setting changes only what gets reported. A matching access is still blocked, so it won't fix a command that fails because the sandbox denied it something.